**Enterprise admin here. Unified Claude access by role: possible?**

Yes, on Enterprise plans. Access to the unified Claude beta, which brings chat and Cowork together in one place, can be set for custom roles in Organization settings > Roles. This option comes in addition to the organization-wide control, where an Owner or Primary Owner turns on "Chat and Cowork unified (beta)" in Organization settings > Capabilities. Anthropic's October 8, 2026 announcement opened the beta to both Team and Enterprise organizations, but it described the custom-role option for Enterprise plans specifically.